**Q: What does an "effort limit" actually limit in Claude Enterprise? Is higher always better?**

An effort limit, part of Claude Enterprise model access settings, caps how much computation members can apply to each response on a given model. Higher effort involves a trade-off: responses are more thorough, but they consume more usage. Setting a maximum determines how far members can go on that scale. The limit is set per model, and the levels aren't uniform. The effort levels available differ depending on the model, and some models don't support effort level settings at all.